**A status line that sometimes stays blank**

Your interface displays whatever Claude says before it pauses for background work, such as a remark that the tests are underway. On some responses it finds nothing to display. This can happen with async tools on the Claude Messages API and isn't necessarily a parsing bug: words written before the pause don't always arrive as a `text` block. The pause in question is a call to `wait`, the tool that you declare in `tools` so that Claude can stand by until a running call has a result.